**Q: Oops, we accepted the Platform Zero Data Retention terms while ineligible customers still share our Microsoft Foundry subscription. How urgent is this?**

Move their traffic right away if they use the Claude models that your terms cover. On Microsoft Foundry, Amazon Bedrock and Claude Models on Google Cloud (Google managed), zero data retention (ZDR) can cover the whole subscription, account or project, and it can turn on any time after you accept the terms.

The intended order on these platforms is to move ineligible customers' traffic before accepting. There is one exception: if Anthropic gave you a later date for a specific model, you can move that model's traffic by that date instead.